A Claude API connection error usually indicates an issue on the user's own end. The potential causes are the user's firewall, their network, or a VPN (virtual private network) that is active while the request runs. Because of this, troubleshooting begins with the local environment: look for rules that block access to the Claude API endpoint, allow the connection, and retry with no VPN in use.